**Q: My plan was to split one MCP server into a "read" toolset and a "write" toolset in the same Claude request, and keep a spare server declared but unused. Fine?**

Both ideas violate the validation rules of the beta MCP connector. Every server in the Messages API request's `mcp_servers` array has to be referenced by exactly one MCPToolset, the `mcp_toolset` object in `tools` that configures that server's tools. Two toolsets pointing at one server is too many, and a declared server with none is too few.

Put the read and write decisions into a single toolset, using `configs` for per-tool settings. For the spare server, either give it its own toolset or drop it from `mcp_servers`.